A voice ordering system for a pizza chain primes Claude before the lunch rush by asking it to say hello and discarding the answer. The developer would like the long menu prompt loaded without any reply being generated.

The Claude Messages API supports this as cache pre-warming, which fills the prompt cache (stored prompt prefixes) ahead of real traffic. The request sets `max_tokens: 0`. The API reads the prompt into the model, writes the cache at any `cache_control` breakpoint, and returns immediately with no output. The breakpoint here sits on the menu's system prompt block. Code handling the response should expect an empty `content` array and `stop_reason: "max_tokens"`, both normal for a pre-warm, plus a fully populated `usage` block. These two response fields look like this:

```json
{
  "content": [],
  "stop_reason": "max_tokens"
}
```